`task_notification` messages gained two fields in version 0.3.337 of the Claude Agent SDK for TypeScript. They appear on the notification that closes a task left unfinished by an earlier process. That message now carries `task_type` along with this reason value:

```ts
reason: "unfinished_at_resume"
```